**Q: Upgraded the Anthropic C# SDK. Can't find `BetaSkill` in the beta Messages namespace anymore. Where did it go?**

It was renamed. In version 12.44.0 (2026-08-27), the beta Messages type `Anthropic.Models.Beta.Messages.BetaSkill` became `BetaContainerSkill`. This type is the container skill reference, the one with `SkillID`, `Type` and `Version`.

Leave your request code's type name alone: the request-side `BetaSkillParams` kept its name in that release.

Watch out for one trap. The name `BetaSkill` still exists, but since 12.44.0 it refers to something else, the Skill object `Anthropic.Models.Beta.Skills.BetaSkill` returned by `client.Beta.Skills.Create()`, `Retrieve()` and `List()`. Wherever you meant the container skill reference, write `BetaContainerSkill`.